Before connecting Claude to a brewery's batch-tracking MCP server at `192.168.4.20`, a developer asks whether the Claude Enterprise MCP tunnel will reach that address without extra setup, and what would happen if a server on an unusual range joined later.

The answer lies in `upstream.allowed_ips`, the `mcp-proxy` field that lists the IPv4 addresses or ranges the tunnel's proxy can connect to. Left unset, it holds `10.0.0.0/8`, `172.16.0.0/12` and `192.168.0.0/16`, so the brewery's server is already covered.

Setting the field changes that. Your list takes the place of all three defaults and is not added to them. When the second server arrives, the list has to name its range and also every private range that the other MCP servers use:

```yaml
upstream:
  allowed_ips:
    - 192.168.0.0/16
    - 100.64.12.0/22
```

A server in `10.0.0.0/8` would need that range listed as well.